An online bookstore runs one agent for reader recommendations. For book-club organizers, the developer wants a different model, a different system prompt, and another set of skills. His first idea is to start the conversation as usual and swap those settings once he knows who is talking.

That order doesn't work in Claude Managed Agents (beta). After a session is created, only the agent's `tools` and `mcp_servers` can change. The `model`, `system`, and `skills` values are not updatable mid-session.

What fits is agent configuration overrides, which let a session run with `model`, `system`, or `skills` values other than the agent's own. They are supplied when the session is created. The bookstore therefore needs to identify organizers before opening the session and apply the overrides at that point. In the Ruby SDK, the system field is spelled `system_`.